Terraform has finished creating a bucket for a spreadsheet-assistant vendor that serves Claude to accounting firms from Google Cloud. The developer wonders how Anthropic learns to use it.

Enterprise Frontier Safeguards (EFS), in beta (Preview on Google Cloud), stores retained prompts and responses in the platform's own Cloud Storage bucket. The data controls API tells Anthropic which buckets and keys to use. Signed in with admin access, since a Console Admin API key can't save buckets or keys, the developer calls it from the Python SDK:

```python
project_number = "123456789012"

client = anthropic.Anthropic()

controls = client.beta.organization.providers.google.projects.data_controls.update(
    project_number,
    cmek={
        "type": "enabled",
        "external_key_ids": {"us": "ekey_011CZkZFr7KpXc4nMgSvQh3w"},
    },
    storage={
        "type": "enabled",
        "buckets": {
            "us": {
                "project_number": "BUCKET_PROJECT_NUMBER",
                "bucket_name": "YOUR_BUCKET_US",
            },
        },
    },
)

print(controls)
```

The `storage` argument maps each region to its bucket. The `cmek` argument holds the customer-managed encryption key settings and maps each region to a registered key's ID.